**Reference: where Agent Skills run**

Agent Skills, the modular packages of instructions and resources that extend Claude, are a stable feature. Availability is defined by platform and by model.

**Platforms**

| Platform | Status |
| --- | --- |
| Claude API | Stable |
| Claude Platform on AWS | Stable |
| Claude Models on Google Cloud (Anthropic managed) | Stable |
| Microsoft Foundry (hosted on Anthropic) | Stable, with conditions |

Two conditions apply on Microsoft Foundry. Agent Skills work there only with Hosted on Anthropic deployments, and the endpoint for downloading a skill version, `GET /v1/skills/{skill_id}/versions/{version}/content`, is not supported.

**Models**

| Family | Supported model IDs |
| --- | --- |
| Fable | `claude-fable-5-2`, `claude-fable-5-1`, `claude-fable-5` |
| Mythos | `claude-mythos-5-2`, `claude-mythos-5-1`, `claude-mythos-5`, `claude-mythos-preview` |
| Opus | `claude-opus-5-6`, `claude-opus-5-5`, `claude-opus-5`, `claude-opus-4-8`, `claude-opus-4-7`, `claude-opus-4-6`, `claude-opus-4-5-20251101` |
| Sonnet | `claude-sonnet-5-6`, `claude-sonnet-5-5`, `claude-sonnet-5`, `claude-sonnet-4-6` |
| Haiku | `claude-haiku-5-5`, `claude-haiku-4-5-20251001` |

Two of these IDs carry a date suffix, `claude-opus-4-5-20251101` and `claude-haiku-4-5-20251001`. The others have none.

**Data retention**

Agent Skills are not eligible for zero data retention (ZDR). Skill data is retained according to standard policy.